How large is this market, how quickly is it growing, and who leads it? An investment analyst named Tobias has to answer those questions about an enterprise technology segment before his team's Friday review.

The market intelligence side of the IDC Quanta plugin for Claude covers these topics. With it, Tobias can ask Claude about market size, growth and forecasts. He can ask about vendor revenue, share and rankings to see who leads. IT spending and vertical spending, meaning spending by industry, are also in scope, as are MarketScape positioning and competitive strategy.

The plugin's Claude marketplace listing describes it as grounded in live IDC data with cited sources, so Tobias has citations for his notes. He needs an IDC subscription to use IDC Quanta, and he adds it from claude.com/marketplace/plugins/idc-quanta.